A payer's general counsel hears that an AI model helps draft referrals about providers' billing. His question is direct: can the model itself decide that a clinic overbilled a certain amount or broke a certain rule?

The fraud-detection skill in Anthropic's anthropics/healthcare repository answers with what it calls "the inviolable line". The model adjudicates, explores and narrates freely, but "any dollar or rule allegation must trace to a detect-stage deterministic recompute". The detect stage is the scripted sweep of the claims, which makes zero model calls. The recompute is the gate in `scripts/gate.js`, which independently recalculates every cited number.

So the skill assigns judgment and narrative to the model and keeps amounts and rule citations with the scripts. It also frames results as "indicators consistent with [scheme]" rather than fraud, because a pattern match doesn't establish intent; that is a downstream investigative or legal determination.